**Prompt audits as a cost lever on the Claude API**

A prompt audit reviews the prompt surface (prompts, skills and tool descriptions) for dated text. It cuts Claude API cost because prompts written for an older Claude model make a newer one over-work. Anthropic's support-desk evaluation showed the effect: prompts carried over unaudited cost noticeably more per ticket on the newer model, with no change in accuracy. The audited versions were cheaper and, in one migration, more accurate. An audit can be skipped when the prompt surface is small and was recently audited.